A contractor for a marina berth-reservation system gets a refusal while connecting the client's Google Cloud bucket from the terminal. His instinct is to rebuild the whole call in cURL just to see what the server really said.

No rebuild is needed. He is using the `ant` CLI against the Admin API to set up customer-owned storage, the Enterprise Frontier Safeguards (EFS) beta feature that keeps a workspace's Sealed Safety Data in a bucket in your own cloud account. When the API refuses a request, `ant` prints the response body in full, so the answer is already in the command's output.

The field to find is `error.details.error_code`: inside `error`, then `details`, then `error_code`. Scrolling back through the printed body to that field takes less time than recreating the request.